A user who is new to the Markifact plugin in Claude, or who wants guidance on its workflow, has a skill meant for that purpose. It covers finding and running marketing operations, choosing connections and accounts, and working with files. That onboarding skill is `getting-started`, and it ships in the OpenAI Ads by Markifact plugin alongside a second skill, `openai-ads`.